Readers of an anonymous sell-side teaser learn in 2-3 sentences whether a 100% sale, a majority stake or growth equity is on offer, what the indicative timeline is, and whom to contact with an expression of interest. Just above that, a template shows Revenue ($XXM), Revenue Growth (XX% CAGR, the compound annual growth rate), EBITDA ($XXM, an earnings measure), EBITDA Margin (XX%) and Employees (XXX). These are the Transaction Overview and Financial Summary parts of the teaser skill in the Investment Banking plugin of Anthropic's anthropics/financial-services repository.